**Change record: adding a route and switching CAs on a Claude Enterprise MCP tunnel**

*Context.* We issue the server certificate for our MCP tunnel in Claude Enterprise. This change adds a third route and moves signing to a new certificate authority (CA). The old CA will be revoked.

*Impact on names.* The current certificate's Subject Alternative Name lists a DNS name for each of two route hostnames, so it doesn't cover the third. The tunnel allows either a DNS name for every route's hostname or the wildcard `*.<your-tunnel-domain>`, which covers all routes. We chose the wildcard.

*Impact on the issuer.* A server certificate must be signed directly by a CA that is active on the tunnel. Active means added to the tunnel, not revoked, and not expired. Once the old CA is revoked, the current certificate no longer meets that rule. A certificate from the new CA meets it only after that CA has been added.

*Impact on key identifiers.* The new CA must have a `SubjectKeyIdentifier`. The new server certificate must have an `AuthorityKeyIdentifier`, and its value must match the new CA's identifier rather than the old CA's.

*Impact on keys.* Both new keys are ECDSA: P-384 for the CA and P-256 for the server certificate. For either key, the permitted named curves are P-256, P-384, and P-521, and both choices are on that list.

*Extended key usage.* Our template includes `ExtendedKeyUsage`. The extension may be left out, but because ours is present, it has to include `serverAuth`. The reviewer should confirm that value on the issued certificate.